# Code review: changes to a Claude Desktop policy on a Claude apps gateway

The entry under review, from the `gateway.yaml` of a Claude apps gateway, gives the `eng-contractors` group Claude Code settings under `cli` and Claude Desktop settings under `desktop`:

```yaml
managed:
  policies:
    - match: { groups: [eng-contractors] }
      cli:
        availableModels: [claude-sonnet-4-6]
        enforceAvailableModels: true
      desktop:
        isLocalDevMcpEnabled: false
        disableAutoUpdates: true
        banner: { enabled: true, text: "Contractor build: internal use only" }
```

It is valid as written. The author proposed four follow-up changes.

**Use `disabledBuiltinTools` to restore a tool denied in `permissions.deny`.** This won't work. The gateway turns bare tool-name `permissions.deny` entries into Claude Desktop's disabled tools and serves their union with `disabledBuiltinTools`, so that key only adds to the list.

**Set `coworkEgressAllowedHosts` to include `*`.** Two cautions apply. The key replaces the egress allowlist that the gateway would otherwise derive from `sandbox.network.allowedDomains`. And with `*` in the served list, Claude Desktop leaves the Code tab's Bash sandbox off unless the gateway serves `allowedWorkspaceFolders` as well.

**Add Claude Desktop's own `managedMcpServers` under `desktop`.** Write its value as an array; Claude Desktop's version of this setting doesn't take an object. Verify the server too: `managedMcpServers`, `coworkEgressAllowedHosts` and `disabledBuiltinTools` in a `desktop` block each need Claude Code v2.1.232 or later on the gateway server.

**Rename `cli` to `code`.** Contractors would lose web search. This policy has a `desktop` key, and in such a policy a `code` block containing settings turns the WebSearch tool off across Cowork, Chat and the Code tab.